Developers who want Zoom meetings transcribed automatically by a bot running on Linux have a written build path in the anthropics/knowledge-work-plugins repository on GitHub. That path relies on Zoom's Meeting SDK for Linux and aims at a bot described as production-ready. It is laid out in the use-case guide titled "Transcription Bot (Linux)", one of the files shipped with the partner-built Zoom plugin for Claude.